**I let Claude Tag use one of my personal connectors for a task in a busy Slack channel. Can a coworker reply in that thread and get Claude to pull things through my account?**

Requests that other people make to Claude in your task's thread run with the channel's own access, meaning what an admin applied to the channel. They don't run with the connectors on your claude.ai account. For the task itself, Claude Tag is designed to take its direction from you. Whatever your coworkers post in the thread is treated as information for the task and not as instructions. A colleague can therefore contribute useful context or ask Claude for something the channel's access covers, while your connector serves the task you handed over.